`actor.user_id` and `actor.email_address` both identify the user in a Compliance API activity, and both are present when `actor.type` is `user_actor`. They differ as join keys for a SIEM (security information and event management system). `user_id` is consistent across every Compliance API endpoint and activity payload, and it survives a change of email or display name, which makes it the primary key. `email_address` is for matching directory email when a stable ID is unavailable.